Create Skill, the Skills API operation that adds a skill on Claude Platform, pairs the `POST` method with the bare base path:

```
POST /v1/skills
```

No `{id}` segment appears in that path. The method is what separates it from List Skills, which uses the same path with `GET`. The only other `POST` operation in the Skills API is Create Version, which targets an existing skill at `/v1/skills/{id}/versions`.